**My tool keeps its data under `%LOCALAPPDATA%`. Sessions could use that folder yesterday, and today it's refused. What changed?**

A likely cause is that an `EBWebView` directory appeared inside it. Anthropic Sandbox Runtime on Windows (alpha) has two wildcard profile exclusions: `EBWebView` under any directory of `%LOCALAPPDATA%` or of `%LOCALAPPDATA%\Microsoft`. For these, a path counts as being above an exclusion when such a directory exists beneath it now, so a tool's own directory there is grantable until one shows up. The check runs when a session starts, for every session and including write roots kept from earlier ones, but not continuously. A path that exists and cannot be listed is refused in the same way as one that holds such a store.